**How to audit environment and deployment files before moving the `anthropic` Python SDK to 1.x**

Some of the work in a 0.x to 1.x upgrade of the Claude API's Python SDK lives in packaging and client setup. This procedure finds it.

1. **Find Python 3.9 floors.** A floor is the lowest interpreter version that a project declares or tests. SDK 1.x needs Python 3.10 or later, so search for `requires-python`, `python_requires`, `python-version`, `py39` and `3.9`. Cover the manifests, the CI config, `tox.ini`, `noxfile.py`, `.python-version` and the `Dockerfile`.

2. **List the pins.** Record each `anthropic` entry in manifests and lockfiles, then each `httpx-aiohttp` or `httpx_aiohttp` entry. These are the pins that the upgrade changes.

3. **Inspect custom headers.** Header maps reach the SDK through `default_headers`, `extra_headers` or `ANTHROPIC_CUSTOM_HEADERS`. In each map, check for one header name written in two casings and for values of type `bytes`.

4. **Review Bedrock clients.** Every `AnthropicBedrock(` and `AsyncAnthropicBedrock(` constructor written for 0.x may depend on the old region fallback, so put each one on the review list.

```bash
rg -n -F -e requires-python -e python_requires -e python-version -e py39 -e 3.9 \
  pyproject.toml tox.ini noxfile.py .python-version Dockerfile
rg -n -F -e default_headers -e extra_headers -e ANTHROPIC_CUSTOM_HEADERS .
rg -n -F "AnthropicBedrock(" .
```

Adjust the file list to match the project. The last pattern matches the async class too, because its name ends with the same text. Leave virtualenvs, `.git`, build output and vendored code out of the search. Save the hits as a checklist, and run the same searches after editing to verify the result.